Last month a gym owner changed the headline, the photo and the audience of her Instagram ad all at once. Sign-ups rose, but she has no idea which change caused it, and she wants the next test to give a clear answer.

The `meta-ads-ab-test-design` skill, one of twelve in the Meta Ads Skills - Automations.app plugin from the Claude marketplace, is built for this. It designs a Meta Ads experiment with three elements: a single variable, a meaningful conversion metric, and guardrails. A single variable means that only one thing differs between versions, so a change in results can be tied to it. A meaningful conversion metric keeps the test focused on an outcome that matters, which for her is membership sign-ups. Guardrails set limits around the experiment. She adds the plugin to Claude from its listing.